**`CLAUDE_CODE_DISABLE_EXPERIMENTAL_BETAS` and beta tool fields**

`CLAUDE_CODE_DISABLE_EXPERIMENTAL_BETAS=1` stops Claude Code from sending beta tool fields such as `strict`:

```bash
export CLAUDE_CODE_DISABLE_EXPERIMENTAL_BETAS=1
```

Developers need it when the upstream provider behind an LLM gateway rejects a beta tool field other than `defer_loading`, because that `400` reaches the developer instead of being recovered. Before the error surfaces, the gateway can see the request again without the tool search fields.